# Questions and answers: adopting the On-Call Kit's triage references

**Do the incidents in `skills/triage/references/test-failures.md` describe real outages?**
No. This file in Anthropic's On-Call Kit repository, anthropics/oncall-kit, is a worked example for triaging CI test failures, and it states: "Everything below is fictional example content — replace it." IDs such as INC-101 and counts such as "seen 3×" are part of the fiction.

**Where do a team's real references come from?**
The Mine phase of `oncall-setup` drafts them from the team's own incident history, keeping the structure that the example shows.

**How large should a reference be?**
The references directory illustrates a growth gradient. The test-failures file and its siblings are the medium shape, a few weeks in. For a later stage, `deploy-rollout.md` shows what a quarter of accreted incidents looks like.

**What does the correlation table hold?**
It holds mined rows of the form "if you see X and Y, it means Z", under four columns: If you see, And, It usually means, and Then.

**How can a reader tell how much weight a row deserves?**
Every row carries provenance: the number of times the pattern was seen and the incidents behind it. In the example, one row ends with *(seen 2×: INC-107, INC-124)* and another with *(seen 1×, unverified: INC-129)*. A row marked unverified is a hypothesis, not a conclusion.

**What should be consulted before forming a theory?**
The example directs the responder to `lessons.md`, specifically to entries tagged `#test-failures`. Its stated reason is that the same three causes account for most repeats.